**Before I trust Anthropic's cache duration numbers for Claude: what workload produced them, and did answer quality move?**

They come from a small agent that triages bug reports. Anthropic inserted pauses ahead of some turns to mimic a person's delay, then compared the prompt cache durations and keep-alive requests. Accuracy stayed inside run-to-run noise at each setting measured.

One detail about the keep-alive figures: for Claude Opus 5.5 and Claude Sonnet 5.5, the measured requests used `max_tokens: 1`, whereas the recommended keep-alive uses `max_tokens: 0`. A `max_tokens: 0` request was also confirmed to refresh an existing cache entry on Claude Fable 5.1, Opus 5.5, Sonnet 5.5 and Claude Haiku 5.5. The results are directional, so measure on your own workload.